The status light for a bakery wholesaler's order-forecast agent is green, because the light only checks whether the recurring job is paused. No forecast has arrived for days.

An unpaused job can still be failing. This one is a scheduled deployment in Claude Managed Agents (beta), and its run records show `session_creation_rejected_error`. Two situations produce that error while leaving the deployment active. One is a retired model on Claude Platform on AWS. The other is a deployment that enables async tools when a run's session can't use them. The wholesaler's deployment has them enabled, and for repeated failures of this kind the fix is to turn them off. In Python:

```python
client.beta.deployments.update(
    deployment.id,
    async_tools={"type": "disabled"},
)
```

Sending `null` instead gets a 400 error. The change applies from the next run.